**Q: I assumed Claude Code plugins could only shell out to scripts. Now I see one that ships a "mod." What is that allowed to do?**

A mod is a different kind of plugin content from a shell script: it runs JavaScript inside Claude Code itself, with your permissions. A mod can also start processes, and Claude Code runs those processes outside the sandbox. The sandbox and permission rules in Claude Code are there for the tool calls Claude makes, not for code that a plugin runs by itself. Treat a mod as code running with your user privileges, and work out what it does before you install the plugin that carries it.